**Worked Example: From Request to Revised Estimates with earnings-analysis**

Suppose an analyst types "Post-earnings report for [Company]". This walk-through follows the instructions of the earnings-analysis skill, found in the earnings-reviewer plugin of Anthropic's anthropics/financial-services repository.

**Checking the fit.** A post-earnings report is one of the skill's listed uses, alongside "earnings update", "quarterly update", "earnings analysis" and "Q1/Q2/Q3/Q4 results". The company is already covered, so no initiation is needed first. Had the analyst asked for an initiation report, a different skill would apply, and a "flash note" or "quick take" would need a different format.

**Finding the right quarter.** The workflow has 5 phases. The first, Data Collection, is given 30-60 minutes, with detailed procedures in `references/workflow.md`. Because the skill warns that training data is outdated, Claude is to write down today's date, search the web for "[Company] latest earnings results", confirm that the release is within the last 3 months, and check the transcript date against the release date, in that order. Suppose the transcript found carries a different date from the release. The skill's rule is to search again, just as it would be for materials more than 3 months old.

**Writing the lead.** With matching dates, the report opens on whether the company beat or missed estimates. The variance is quantified in the manner of the skill's illustration, "Revenue beat by $120M or 3%", and the text explains why results differed from expectations.

**Revising the forecast.** Forward estimates are then updated in light of the quarter. Old and new estimates are shown clearly, with an explanation of what changed and why.